**Q: With the Claude Code Telegram plugin, I assume Claude can fix a typo in a message I sent and react with any emoji it likes?**

Neither is possible. The plugin's `edit_message` tool works only on messages that the bot itself previously sent. It is useful for progress updates, where a "working…" message is later edited into the result. The `react` tool adds an emoji reaction to a message by its ID, but it accepts only Telegram's fixed whitelist, which includes 👍, 👎, ❤, 🔥 and 👀. These two tools sit beside `reply`, which sends to a chat.

Separately, inbound messages trigger a typing indicator automatically, so Telegram shows "botname is typing…" while the assistant works on a response.